**Q: I wrote a rule that pages the on-call engineer whenever Claude's web search tool hands back zero results. It fires on odd product codes. Is the tool broken in those cases?**

The tool is working. In the Claude Messages API, a `web_search_tool_result` block whose `content` is an empty list describes a search that ran successfully and matched nothing. It is not an error, and it carries no error code.

A real failure has a different shape: `content` is one error object of type `web_search_tool_result_error` rather than a list. That gives three cases to tell apart: a list with results, an empty list (success, no matches), and an error object (failure). Point the alert at the third case only.